**I'm mocking the plugin marketplace response for tests. What realistic values should fields like type, source and sync_status have?**

The example response for the Claude API's Get Plugin Marketplace endpoint (`GET /v1/organizations/plugin_marketplaces/{marketplace_id}`, Claude Enterprise only) gives you usable values. Its top-level `type` is `"plugin_marketplace"`, `default_installation_preference` is `"auto_install"`, `source` is `"directory"` and `sync_status` is `"success"`. The nested `owner` object has a `type` of `"organization"`. Here is that excerpt:

```json
{
  "default_installation_preference": "auto_install",
  "owner": {
    "type": "organization"
  },
  "source": "directory",
  "sync_status": "success",
  "type": "plugin_marketplace"
}
```

Keep the two `type` fields apart in your fixture: one sits at the top level and the other inside `owner`. These values come from one example marketplace, so treat them as a sample rather than a full list of possibilities.